Restoring an archived classic project in Claude brings back the original but not the work done in its newer counterpart. That archive exists because a user on a Team or Enterprise plan chose to move that single project to the new version of projects, a public beta. Any tasks that ran in Claude Desktop remain on the computer where they ran. This optional, project-by-project step is called upgrading.